**We stream all our Claude responses. I was told cache diagnostics only works on non-streaming calls, so are we stuck?**

You are not stuck, because streaming is supported. The full `diagnostics` field, which reports where a request diverged from the previous one, arrives on the `message_start` event.

With the Python SDK, pass the previous response's `id` to `client.beta.messages.stream(...)` and read the result from the final message. In this example, `r1` is an earlier response whose request included `diagnostics`, and `SYSTEM` is the same system prompt it used:

```python
with client.beta.messages.stream(
    model="claude-opus-5-6",
    max_tokens=1024,
    cache_control={"type": "ephemeral"},
    system=SYSTEM,
    messages=[
        {"role": "user", "content": "Outline chapter 1."},
        {"role": "assistant", "content": r1.content},
        {"role": "user", "content": "Now outline chapter 2."},
    ],
    diagnostics={"previous_message_id": r1.id},
) as stream:
    for text in stream.text_stream:
        print(text, end="", flush=True)
    r2 = stream.get_final_message()

diagnostics = r2.diagnostics
```